Signatures that type a message as `Anthropic::MessageParam` cause trouble in both Ruby type systems under Claude API SDK v2 (API version `2026-10-21`). RBS sees neither `role` nor `content` on such a value, and Sorbet no longer accepts an instance for it. Sorbet users also find `OrHash` only on the individual role classes. The fix in RBS is the alias `Anthropic::Models::message_param` (beta: `Anthropic::Models::Beta::beta_message_param`). The fix in Sorbet is `Anthropic::MessageParam::Variants` (beta: `BetaMessageParam::Variants`).